**How slow is too slow for a test run when agents are working in the repo?**

About two minutes is the threshold given in Anthropic's article "The path to an AI-native SDLC" (software development lifecycle). Teams getting a codebase ready for agents are advised to measure how long their test command takes. When it runs longer than roughly two minutes, the recommendation is to find a faster subset of tests that covers the area the team plans to change. Tests matter here because the article counts them among the deterministic checks that show an agent whether its work is correct.